Since Sam gave his scheduling server a real hostname, every token has been turned away with a `403`. The response says nothing about missing permissions.

When an OAuth-protected MCP server returns `403` for every token and there is no `insufficient_scope` error, the `Host` or `Origin` header might have been refused. The MCP authorization guide's example servers listen only on localhost and reject any other `Host`.

The status varies by stack. For a refused `Host`, the MCP Python SDK answers `421` and ASP.NET Core answers `400`.

Sam needs to configure what he accepts. In TypeScript, he passes `host`, `allowedHosts`, and `allowedOrigins` to `createMcpExpressApp`. In Python, `allowed_hosts` and `allowed_origins` are set on a `TransportSecuritySettings` object passed as `transport_security` to `mcp.run`. The C# example has `allowedHosts` and `allowedOrigins` lists.